The BioRender connector for Claude, also called the BioRender integration, does three jobs. It searches BioRender's library of scientific templates, it finds the user's own BioRender files and files shared with them, and it drafts new figures. A draft can start from a written description, a sketch, or a template. The connector requires an active BioRender account. Searching is free on all BioRender plans, while drafting a figure counts toward the user's BioRender AI usage.